A unique-key violation crashes a brewery's chat archive loader whenever a months-old conversation arrives for the second time. The loader resumes the Compliance API chat list (`GET /v1/compliance/apps/chats`, for Claude Enterprise organizations) with `order_by=updated_at` from a saved `after_id` cursor, and repeats are expected in that mode.

An older chat moves ahead of the saved cursor in three cases: it receives a new message, it is moved into or out of a project, or it is deleted in claude.ai. A rename or any other edit carries no such guarantee, so a stored `name` may lag behind.

The loader should be idempotent, keyed by the chat `id`: seeing the same ID again updates the existing record instead of inserting another. It should also check `deleted_at`. When that field is populated, the chat has no content left to fetch, so the loader records it as deleted rather than updated.